The beta Skill Versions API on the Claude platform is the part of the Skills API that handles the versions of a skill. Its reference, at platform.claude.com/docs/en/api/beta/skills/versions, lists five operations: Create Skill Version, List Skill Versions, Download Skill Version Content, Get Skill Version and Delete Skill Version. Every one of them sits under the path `/v1/skills/{skill_id}/versions`, where `{skill_id}` is a placeholder for the skill's identifier.

```
POST   /v1/skills/{skill_id}/versions
GET    /v1/skills/{skill_id}/versions
GET    /v1/skills/{skill_id}/versions/{version}/content
GET    /v1/skills/{skill_id}/versions/{version}
DELETE /v1/skills/{skill_id}/versions/{version}
```